**I'm scripting the lifecycle of a Zoom marketplace app: make it, change it, remove it. What permission covers those steps?**

The Zoom classic OAuth scope `marketplace_app:write` covers all three. Its description in the Zoom plugin's classic-scopes reference (part of the anthropics/knowledge-work-plugins repository) is "Edit marketplace app", and it has exactly three associated APIs: "Create apps", "Update an app by manifest" and "Deletes an app". The update API it lists works through the app's manifest. Validating a manifest and exporting one from an existing app are not among its three APIs. Those two operations are listed under `marketplace_app:read` and `marketplace_app:read:admin` instead.